**`quickdesign video generate` for segments 2 through N**

In the QuickDesign skill's voice-continuity workflow, `quickdesign video generate` produces each segment after the first, with segment 1's extracted audio passed as the voice reference:

```bash
quickdesign video generate \
  --provider seedance \
  --reference-image <same-or-different-image> \
  --reference-audio ~/path/to/seg1-audio.mp3 \
  -p "<scene + 'The person says: \"...\"' + no-music + no-subs + 9:16>" \
  --duration 12 --resolution 1080p --aspect-ratio 9:16 \
  --wait -o segN.mp4
```

The reference image may be the same as before or a different one. The prompt carries the scene, that segment's own quoted speech, no-music, no-subtitles and 9:16. Seedance 2.0 R2V generates native audio for the segment while matching the reference's voice character.